A furniture maker faces a pile of bill problems: a lumber price rise, a short shipment of hinges, and an error in a month that is already closed. She cannot tell which ones are hers to settle.

The ap-processor skill in Anthropic's small-business plugin tells Claude to sort exceptions before presenting them, because some are the owner's problem and some are the vendor's. It uses three buckets:

- **Owner decides:** coding questions, whether to accept a price increase, and whether to short-pay (pay less than the billed amount).
- **Vendor must answer:** quantity shorts, missing invoices, and charges for undelivered goods.
- **Bookkeeper handles:** prior-period corrections and anything already closed.

Under this sorting, the lumber price rise is her own decision. The missing hinges go to the vendor to explain, and the closed-month error belongs to her bookkeeper.